The EU endpoint type, an inference profile for routing across multiple regions within one geography, appears next to Global in every `eu-` region where Claude in Amazon Bedrock serves the Messages API. There are eight such regions: Frankfurt, Zurich, Stockholm, Milan, Spain, Ireland, London, and Paris. Just two of them add the "In-region only" mark for direct single-region routing without an inference profile, namely Stockholm (`eu-north-1`) and Ireland (`eu-west-1`).